**When mentioning Claude in a Slack channel brings a notice or silence**

A mention of Claude that returns a notice, or nothing at all, is what happens in a channel left on the retired earlier Claude in Slack. The fix belongs to an admin, who finds the channel's page under **Claude's access > Channels** and changes **Claude Tag version** on its **Advanced** tab. The value should be **New**, replacing the setting shown as **Legacy (disabled)**.